**What does a `PreToolUse` hook get to see about the tool call?**

TypeScript Agent SDK. I expected `tool_input` to be typed per tool, but the compiler won't let me read its properties.

That's because `tool_input` is declared as `unknown`. The full input type is `PreToolUseHookInput`:

```typescript
type PreToolUseHookInput = BaseHookInput & {
  hook_event_name: "PreToolUse";
  tool_name: string;
  tool_input: unknown;
  tool_use_id: string;
  mcp_server?: McpServerProvenance;
};
```

Along with the shared `BaseHookInput` fields such as `session_id` and `cwd`, you receive the tool's name, its input and the `tool_use_id` string. Narrow `tool_input` yourself before reading from it. The optional `mcp_server` field appears when the tool comes from an MCP server, and it requires Agent SDK v0.3.274 or later.